Lucía, a technical writer, follows a Model Context Protocol (MCP) discussion group that she once found useful. Calls have stopped, the Discord channel is silent, and the problem it was set up to explore seems settled. Newcomers still wander in and ask questions that nobody answers. She wonders who has the power to close it.

For an MCP interest group, that authority belongs to the project's Core Maintainers or Lead Maintainers. They may retire an interest group that is no longer active or no longer needed. Interest groups are ongoing for as long as their topic is relevant, so they do not end on completed deliverables the way working groups do. Lucía cannot retire the group herself, but she can point out its state to a Core Maintainer or Lead Maintainer.